**Writing a preflight checklist for PDFs going to Claude. What goes on it?**

Three checks belong there:

1. **Format:** a standard PDF with no password and no encryption.
2. **Size:** a request of at most 128 MB on the first-party Claude API. Other platforms can have different request size limits.
3. **Pages:** at most 600 per request, dropping to 100 when the request's context window is under 1M tokens.

Run the size and page checks against the whole request payload, because both limits cover everything in the request, including any non-PDF content that travels with the documents. A per-file check would miss a request that combines several items. Passing all three checks still leaves one risk: a dense or large PDF can fail before it reaches the page limit.